**Q: My client reads events from a Managed Agents session on Amazon Bedrock and picks up built-in tool results by looking for `agent.tool_result`. That catches all of them, right?**

Not reliably. In the beta Managed Agents API on Amazon Bedrock, the result of a built-in tool call can arrive as a `user.tool_result` event or as an `agent.tool_result` event. A client that matches only one of those types can miss results, so handle both.

The same rule applies to both ways of reading a session: List Events (`GET /anthropic/v1/sessions/{session_id}/events`) and Stream Events (`GET /anthropic/v1/sessions/{session_id}/events/stream`). Whichever endpoint you use, treat either event type as a possible built-in tool result.